A developer at a tiny civic engagement group is swamped by public comments arriving as chat messages, audio recordings and web forms. Officials want a summary, but he doesn't want individual voices to vanish in it.

A team quoted on Anthropic's Claude for Nonprofits page faced the same problem. It described itself as "smaller than a soccer squad" and tasked with turning thousands of citizen suggestions into credible government policy. The team said Claude Code, Anthropic's coding tool, helped it rapidly prototype and iterate on a tool for the job. That tool turns feedback from WhatsApp, voice notes and forms into traceable, clustered reports. According to the team, governments can then see both the aggregated suggestions and the voices that ultimately shape public policy.